A consumer protection question lands on a student's desk at a clinic whose uploaded materials all concern housing. He wonders whether the research assistant will stretch one of those housing files to look relevant.

Under the `research-start` skill in Anthropic's legal-clinic plugin (anthropics/claude-for-legal), Claude is told not to do that. The skill first has Claude compare the issue against the clinic's seed documents, which are the handbook, filing guides, memos and similar files that the supervising attorney uploaded at setup. If none match, Claude is to say so plainly, in these words:

"No clinic seed documents match this issue — proceeding straight to primary sources"

The instruction that follows is "Don't fabricate a match." The student then gets the remainder of the roadmap, with likely statutes, case law areas and search terms offered as unverified leads.